**Q: I assume it's still worth saving a report definition in Anthropic's Small Business plugin even when nothing can run it automatically. Am I right?**

Yes. The plugin's chain-seams guide says to save the definition either way, whether or not the runtime offers real scheduled tasks. Saving is the part that works, and it is what makes the rerun cost nothing. It does not trigger a run, since the plugin has no scheduler and a stored word like "weekly" is only a string. For how to save, the guide points to the saved-reports pattern in the `report-builder` skill, which also handles the read-only-folder case honestly. The guide regards a cadence that the owner has to trigger as a real product.